**A run that fails before Claude starts**

If a workflow using the Claude Code GitHub Action fails before Claude has done anything, one possible cause is who triggered it. The Action examines the triggering actor first, and a single rejection is enough to fail the run. Switching modes doesn't avoid this, because a workflow that waits for `@claude` and a workflow that supplies a `prompt` are screened alike. The two gates are the write access check, which concerns the user's repository access, and the human actor check, which concerns bots.